Moving between tabs in a Claude Code tabbed dialog takes Tab or Right to go forward and Shift+Tab or Left to go back. The keys switch tabs when focus is on the tab row. In certain dialogs, `/help` and `/sandbox` among them, they work even when you are inside the content of a tab. For rebinding in `~/.claude/keybindings.json`, the forward move is `tabs:next`, the backward move is `tabs:previous`, and their context is `Tabs`.